The `sdkSecret` parameter of Zoom's `client.join()` call existed in v2.x and was removed in v3.x, according to the SDK Upgrade Guide in the partner-built Zoom plugin (Anthropic's knowledge-work-plugins repository). In v3.x the call takes `sdkKey`, `meetingNumber` and a new `signature` generated on the server. The guide's action item is to update to server-side signature generation for security.

```javascript
// Old (v2.x)
client.join({
  sdkKey: key,
  sdkSecret: secret,  // REMOVED in v3.x
  meetingNumber: number
});

// New (v3.x) - signature generated server-side
client.join({
  sdkKey: key,
  signature: serverGeneratedSignature,  // NEW
  meetingNumber: number
});
```